/actvox-status is a slash command included in the ActVox plugin for Claude, the marketplace plugin for reading and updating a shared ActVox workspace. It has two jobs: it checks the ActVox connection, and it shows what the workspace holds. Running it changes no pages, no tasks and no comments in the workspace.